After installing another plugin, a freelance game developer named Leila notices that one of the hooks in her own Claude Code mod no longer seems to take effect. She suspects the new plugin but has no idea how to confirm it.

The transcript is the place to look. In Claude Code, when a plugin that runs first skips one of a mod's hooks, the transcript says so, and the message names both the event and the plugin. If the newly installed plugin runs ahead of Leila's mod and skips, say, her `tool.check` hook, the transcript reports the skip and identifies `tool.check` as the event along with the plugin responsible. With those two names she knows which hook was passed over and which plugin skipped it.